**Can user turns carry citations in the Claude Messages API? Would nesting the text in a search result get around any restriction?**

Under Claude API version `2026-10-21`, a `text` block with a non-empty `citations` array can't be sent in a `user` message. The Messages API answers such a request with a 400 error.

Nesting makes no difference. The error applies both when the `text` block sits directly in the `user` message and when it sits inside a `search_result` block in that message. The trigger is a `citations` array with entries in it. If your code copies cited text blocks into user turns, strip the citation entries from those blocks before you send requests with `anthropic-version: 2026-10-21`.